An operations engineer at a mostly Windows shop has been trying out the Claude apps gateway on a colleague's Mac. Now she needs a production home for this self-hosted service, which sits between Claude Code clients and a model provider. Her first ideas are a spare Windows server or a ready-made Helm chart.

Neither is an option. Windows server is not supported, and macOS is for local development only, so the gateway should be deployed on Linux. No Helm chart is available either. The gateway runs as a standard stateless Deployment.

For production, the options include Kubernetes and Cloud Run. The server is included in the `claude` binary and starts like this:

```bash
claude gateway --config gateway.yaml
```